Server-side logic that has to run around a page request on StoreConnect is written in Liquid controller templates. Working with them involves the before/after/final phases, a rule about the registered controller/action key, and action tags, of which params and variables are two. Within the Claude marketplace plugin StoreConnect Agent Skills, these topics are handled by the `storeconnect-controllers` skill.